**Just started with Anthropic's Compliance API. The transcript of a Cowork session from someone's desktop begins mid-conversation, after one empty record. Did my paging skip something?**

Look at that first record's `provenance` field, which describes how its content was captured. If the `type` is `content_unavailable` and the `reason` is `retention_elapsed`, your paging is fine. The session's earliest calls have passed the retention period, and the local session messages endpoint (Claude Enterprise only) opens the transcript with a single placeholder for them:

```json
{"type": "content_unavailable", "reason": "retention_elapsed"}
```

You get one placeholder with an empty `content` array, and the messages still retained follow it. Once every call in the session has aged out, the endpoint returns 404 Not Found instead of a transcript.